# Worked example: choosing a partner for the web search tool

Two requests arrive for an assistant built on the Claude API. Both need the web search tool, but each calls for a different second tool.

**Request A: "What does this protocol's specification say about retries? Quote the passage."**

The answer sits inside a long document, and a search snippet can't fully capture it. The matching design is cite-then-fetch, which combines web search with the web fetch tool. Search surfaces candidate URLs, and fetch retrieves the full content of a page.

```json
{
  "tools": [
    { "type": "web_search_20260209", "name": "web_search" },
    { "type": "web_fetch_20260209", "name": "web_fetch" }
  ]
}
```

In this pattern Claude runs a search, reads the snippets, selects the two or three results that look relevant and fetches only those, which avoids pulling every page upfront. Having the complete page lets it cite specific passages. Documentation pages and articles are suited to the same approach.

**Request B: "Compare this quarter's earnings across the top five cloud providers."**

Here the figures must be up to date, and producing the comparison takes real computation. The research agent pattern applies, with code execution as the partner:

```json
{
  "tools": [
    { "type": "web_search_20260209", "name": "web_search" },
    { "type": "code_execution_20260521", "name": "code_execution" }
  ]
}
```

Claude searches for the data and writes Python that processes, tabulates or visualizes it.

**What differs.** The `web_search_20260209` entry is identical in both arrays. Request A lacks full text, so it gets `web_fetch`. Request B lacks analysis, so it gets `code_execution`.